Anthropic's Model Safety Disclosure Program on HackerOne accepts reports of harmful outputs produced by Claude. As an example of a harmful output, Anthropic names content that could meaningfully assist cyber, biological, or chemical threats. Output of that kind is a model safety issue, alongside jailbreaks and prompt injections, and the program is the place to report it.